**An unrequested card with an Add button in a Claude Code cloud session**

Partway through a task in a Claude Code cloud session, a card may show up that nobody requested, naming one or several plugins alongside an **Add** button. Ignoring it is fine: the work continues whether the card gets an answer or not. The card is a plugin suggestion, which is how Claude points out plugins for the current task, and it needs no prompt from the user to appear.